On a Claude Enterprise plan an admin hands out verified cyber access by role, while in Claude Console (API) the admin does so by workspace, and both can obtain any of the three tiers. A Team plan works differently: it is limited to Defense Access, and approval covers all of its users. Individuals on Pro, Max, or Ultra are likewise limited to Defense Access. These are the plan rules of Anthropic's Cyber Verification Program (CVP).